The iOS backend and the Android backend of a birdwatching identification app each have their own Claude credential, and so do several internal experiments. A developer wants token figures for the two mobile backends with the experiments left out.

The `api_key_ids[]` filter on the usage endpoint of the legacy Usage and Cost API handles this for Claude Console organizations. The developer looks up the IDs with the List API Keys endpoint, then adds one `api_key_ids[]` parameter per key:

```bash
curl "https://api.anthropic.com/v1/organizations/usage_report/messages?\
starting_at=2025-01-01T00:00:00Z&\
ending_at=2025-01-08T00:00:00Z&\
api_key_ids[]=apikey_01Rj2N8SVvo6BePZj99NhmiT&\
api_key_ids[]=apikey_01ABC123DEF456GHI789JKL&\
bucket_width=1d" \
  -H "anthropic-version: 2026-10-21" \
  -H "x-api-key: $ANTHROPIC_ADMIN_KEY"
```

The request itself is authenticated with an Admin API credential; a key scoped to a single workspace doesn't work. New integrations should use the Usage and Cost Analytics API, in beta.